# Troubleshooting: a blocked action can't be approved from Recently blocked

**Applies to:** Claude Code in auto mode, where a classifier reviews tool calls. In the terminal, the **Recently blocked** tab of `/permissions` normally lets you approve a blocked action. It can't do so in the first two cases below.

## The row reads `This row can't be approved here`

**Cause:** the row is unable to show all of the action's command or input.

**Fix:** if you intended the action, tell Claude in your next message, and Claude may try it again. To read the call first, find it in the conversation. When it appears shortened or folded into a summary line, `Ctrl+O` opens the transcript viewer.

## The action has no row

**Check:** look at the text beneath the call in the conversation. A dim `Not run · auto mode's check had no usable answer` row, or a classifier error such as `Auto mode could not evaluate this action`, identifies this case.

**Cause:** the classifier gave no verdict, and Claude Code blocked the call without one. This differs from a `Blocked by auto mode` line, where the classifier did judge the call unsafe.

**Next step:** for a `Not run` row, press `Ctrl+O` and read the full message.

## You are in the desktop app

Allow the action from the `Blocked by auto mode` prompt, or name the action and its specifics in your next message so that Claude can retry it.

## You only need to see what was denied

The command or URL behind a denial can be read in three places: the **Recently blocked** tab in the terminal, the tool call in the conversation, or a `PermissionDenied` hook.